**Checking whether the organization qualifies first**

Kofi is a contractor asked by two clients to report programmatically on who has been given their staff-built Plugins. One client has a Claude Enterprise organization. The other works only through a Claude Console organization that its developers use. He wonders whether a single script can serve both.

It can serve only the first. The Claude Plugins API, which includes List Plugin Shares (`GET /v1/organizations/plugins/{plugin_id}/shares`), is available to Claude Enterprise organizations only. It is not available to Claude Platform (Claude Console) organizations. There is one more exclusion: organizations with HIPAA readiness enabled don't have the Plugins API either.

Before writing code, Kofi confirms two things with the first client: that the organization is Claude Enterprise, and that HIPAA readiness is not enabled. He tells the second client that this API doesn't cover its organization.